**First steps of a bootstrap script for an Anthropic organization**

A bootstrap script might read the organization's details, create a workspace named Production and keep the new workspace's ID for the calls that follow. With the Claude Admin API in Python, the details come from `client.beta.organization.retrieve()` and the workspace from `client.beta.organization.workspaces.create()`. A team writing in TypeScript, Go, Java or another SDK language can carry the structure over, because every operation keeps its shape across languages.

```python
info = client.beta.organization.retrieve()
ws = client.beta.organization.workspaces.create(name="Production")
client.beta.organization.workspaces.members.add(
    ws.id, user_id="user_...", workspace_role="workspace_developer"
)
```